`platform_federation_issuer_updated` is the compliance activity type that the Claude API's `GET /v1/compliance/activities` uses for an update to an OIDC federation issuer, a registered external identity provider. `federation_issuer_id` identifies the issuer. An optional `updates` array lists changes, and each entry has `type`, `current_value` and `previous_value`. The entry's `type` names the field that changed and takes one of these values: `ca_cert_pem_sha256`, `check_jti`, `discovery_base`, `issuer_url`, `jwks_keys_sha256`, `jwks_polling_disabled_at`, `jwks_source`, `jwks_url`, `max_jwt_lifetime_seconds`, `name` or `unspecified`.